**Briefing for a finance director: billing Claude usage that happens outside projects**

Departments and clients don't do all of their Claude work inside claude.ai projects. People also open standalone chats and run Claude Code and Cowork sessions. If the organization charges Claude costs back, a report from the Usage and Cost Analytics API can include that work by using chat and session tags, which are labels placed on chats and sessions that aren't in a project.

*Availability.* The reports are in beta, and only eligible Claude Enterprise organizations can get them. The engineering team will need the beta header, `analytics-usage-cost-2026-08-24`.

*How cost is assigned.* Location decides which tag value applies. When usage happens in a project, the project's value receives it. When usage happens outside a project, it goes to the value on that chat or session.

*What changes in the numbers.* Take the tag `cost_code` with the value `CC-4410`, set on a project that cost $200 USD and on a separate chat that cost $50 USD.

| Report | Shown for `CC-4410` | The chat's $50 USD |
| --- | --- | --- |
| By project tag | $200 USD | Listed with no value |
| With chat and session tags | $250 USD | Included in the value |

A report by project tag remains the right choice when only project tags should count.

*What it takes to start.* The prerequisites of a report by project tag apply: access, a tag key, and an Analytics API key. The organization also needs a tag that members can add to chats and sessions. Tagged projects are optional, so an organization that has never tagged a project can still run the report.